**Will the Admin API provision the S3 bucket for me?**

*I figured that registering an External Storage for Enterprise Frontier Safeguards spins up a bucket on Anthropic's side. So I can skip creating one?*

No, you still create it yourself. With customer-owned storage, a feature of Enterprise Frontier Safeguards (EFS, in beta), the Amazon S3 bucket that holds a workspace's Sealed Safety Data sits in your own cloud account. An External Storage in the Admin API is Anthropic's record of that bucket and is a different thing from the bucket.

What the Admin API offers is a way to register the bucket, check it, and attach it. The setup file is the exception to the API route: you get that from the Claude Console.